**Q: On our team one engineer ends up handling nearly every incident, and CODEOWNERS doesn't match who actually responds. How does the oncall-kit setup deal with that when it picks escalation owners?**

Both issues come to you as questions in Phase 2 (Interview) of Anthropic's `oncall-setup` skill. Phase 1 flags a routing-tree conflict wherever CODEOWNERS or module ownership disagrees with who really responded. In the Interview, Claude is to resolve every such conflict with the team and collect the real group handles, since routing goes to groups rather than individuals.

When one person handled most incidents across failure classes, Phase 1 records a bus-factor finding. Claude raises it in the Interview as a resilience question, and the team decides whether the tree should distribute load differently than history did.